**Style guide entry: writing WIF Admin API snippets for a multi-language wiki**

Snippets that manage Workload Identity Federation (WIF) through the Claude Admin API must use each SDK's own spelling.

**Rule 1: match the casing of the service-accounts accessor to the language.**

- Python and Rust use snake_case: `client.organization.service_accounts` and `client.organization().service_accounts()`.
- TypeScript, Java, and PHP use camelCase: `client.organization.serviceAccounts`, `client.organization().serviceAccounts()`, and `$client->organization->serviceAccounts`.
- C# and Go use PascalCase: `client.Organization.ServiceAccounts`.

**Rule 2: keep the `federation` segment for issuers and rules.** Service accounts hang directly off the organization, while issuers and rules are nested.

| Language | Issuers | Rules |
| --- | --- | --- |
| Python | `client.organization.federation.issuers` | `client.organization.federation.rules` |
| C#, Go | `client.Organization.Federation.Issuers` | `client.Organization.Federation.Rules` |
| Java, Rust | `client.organization().federation().issuers()` | `client.organization().federation().rules()` |
| PHP | `$client->organization->federation->issuers` | `$client->organization->federation->rules` |

Java and Rust agree on issuers and rules but differ on service accounts, so check that line when you copy between them.

**Rule 3: show Python methods in their standard shape.** Service accounts and issuers share one pattern. Pass keyword arguments to `create`, iterate over `list(limit=20)` with `for`, and hand `archive` the ID as a positional string. Print `id` and `archived_at` from the archived object.

```python
import anthropic

client = anthropic.Anthropic()
accounts = client.organization.service_accounts

accounts.create(name="inference-worker", organization_role="developer")

for account in accounts.list(limit=20):
    print(f"{account.id}: {account.name}")

archived = accounts.archive("svac_01ABCDEFabcdef0123456789XY")
print(archived.id, archived.archived_at)
```

State above each snippet that it needs an OAuth token with the `org:admin` scope.